An engineering lead, Hana, has three different checks in mind. A teammate's latest git changes need a look, one file seems suspicious, and an inherited project has never been examined for security problems at all. She also wants to know where the code goes when it is checked.

The Black Duck Security Scanner plugin, listed in the Claude marketplace, covers all three scopes. It can scan git changes, individual files or full projects for security vulnerabilities, using Black Duck Signal's AI-powered analysis. Hana can therefore match the scan to each job: the changes, the single file or the whole project.

Her second question is answered by a note on the plugin's listing: "scanned source content is transmitted to Black Duck's remote analysis endpoint for processing." The code that she scans is sent to Black Duck to be analyzed.